**Web connector or desktop extension: which one do I pick?**

*I'm new to this. Some of my stuff is in Notion and some is in folders on my laptop, and Claude offers two types of connection. I honestly can't tell which I'm supposed to use.*

Go by where the work lives. In most cases, files and tools on your computer call for a desktop extension, which runs locally through the Claude Desktop app. A service hosted on the internet, like Notion or Slack, calls for a web connector, which links Claude to a cloud service.

For your setup, that points to one of each: a web connector for Notion, and a desktop extension with local file access for the folders on your laptop. The extension requires the Claude Desktop app rather than the web interface.